**Peer review notes on three drafts**

These comments compare a colleague's AI-assisted drafts with the guidance in Lesson 4 of Claude Academy's AI Fluency for Educators course.

**Lecture slide deck.** The setup matched the guidance: course context, presentation style, template, and a clear split between what the slides carry and what is said aloud. You also went from an outline to one crucial slide developed in detail, then to the full deck. The final check is unfinished. Please verify factual accuracy, mark where images or citations are needed, and document how AI contributed.

**Study/revision guide.** Key concepts and self-check questions at varying difficulty are present. Anticipated misconceptions and connections to other course topics are missing, so ask the AI for both. It also needs to know how your students study and whether this is for independent study or guided review. Before release, confirm that the answer keys are accurate, that the guide aligns with your assessments, that it is accessible and clear, and that citations are added where needed.

**Interactive in-class exercise.** You described the classroom setup, class size, available time and learning goals. The draft does not yet say how students form groups or share results, and it has no timing or facilitation notes. Ask the AI to help anticipate different student responses, and decide what you will do if the activity runs too fast or too slow. The final check here is to test the instructions for clarity, consider accessibility and different learning styles, and plan for contingencies.